**`passively-stop-share` and `share-privilege-change`**

`passively-stop-share` is an event in the Zoom Video SDK for Web that fires when the local user is forced to stop sharing a screen. Its payload is a value of the `PassiveStopShareReason` enum. `share-privilege-change` fires when the host changes the share settings, and it delivers `{ privilege }`. The screen-share guide in the partner-built Zoom plugin (anthropics/knowledge-work-plugins) advises handling the first event because the host may force a user to stop.

```javascript
client.on('passively-stop-share', (payload) => {
  console.log('Forced to stop sharing. Reason:', payload);
});

client.on('share-privilege-change', (payload) => {
  console.log('Share privilege:', payload.privilege);
});
```